**The embeddings response of the Atlas Embedding and Reranking API**

The Atlas Embedding and Reranking API answers a Voyage AI embeddings request with a JSON object. Its top level has `"object": "list"`, a `data` array, the `model` name, and `usage.total_tokens` for token usage. Every entry in `data` has `"object": "embedding"`, an `embedding` array of floats, and an `index`. This response is for two texts embedded with `voyage-4`:

```json
{
  "object": "list",
  "data": [
    {
      "object": "embedding",
      "embedding": [-0.013131560757756233, 0.019828535616397858 /* ... */],
      "index": 0
    },
    {
      "object": "embedding",
      "embedding": [-0.0069352793507277966, 0.020878976210951805 /* ... */],
      "index": 1
    }
  ],
  "model": "voyage-4",
  "usage": {
    "total_tokens": 10
  }
}
```